**Domain errors: origin, wording and status**

Domain errors are the Claude Tag API errors that come from a request to change a Bundle's domain entries, which allow or block hosts. Their messages use the name "Bundle Domains" for those entries. `domain_read_only`, `domain_limit_exceeded` and `credential_host_restricted` on a domain entry have status `400`. The only exception is `domain_already_exists`, which has status `409`. The Claude Tag API is in beta and available to Claude Enterprise organizations only.